**Can I issue the new server cert first and ask our admin to register the new CA afterward?**

Do it the other way around. When you replace a certificate authority (CA) that you supplied with its key to a Claude Enterprise MCP tunnel, an Owner (Owner or Primary Owner) adds the new CA to the tunnel before you issue any server certificate from it. Even earlier, as the first step, print and record the old CA's fingerprint. That value identifies which entry under **Certificates** gets revoked at the end. One cleanup task comes after you check the certificate and restart or reload the proxy: move the new `ca.key` out of the directory where you created it and into your secrets manager.